**Glossary: seven terms for per-session sandboxes in Claude Managed Agents**

These definitions cover self-hosted sandboxes in Claude Managed Agents, a beta feature (header `managed-agents-2026-04-01`), where each session gets a fresh sandbox.

**Environment key.** A credential that gives access to every session in the environment. It must stay out of the sandbox, since the agent's commands can read the worker's environment variables.

**Work item secret.** A credential that Anthropic issues for one session, carried in a claimed work item's `secret`. It belongs only in the sandbox serving that session and should never be logged.

**Single-process worker.** A worker that both claims and runs sessions, namely `ant beta:worker poll` without `--on-work` or `EnvironmentWorker` with `run()` (Go: `Run()`). It hands the secret along without your help.

**Forwarding.** Your job whenever your code sits between the claim and the worker, as it does with `ant beta:worker poll --on-work` or an SDK poller.

**SDK poller.** The way to claim work from your own code. It polls the queue and gives you each claimed session, and you launch the sandbox. Python exposes it as `client.beta.environments.work.poller()`, TypeScript as `new WorkPoller()`, and Go as `environments.NewWorkPoller()`.

**SDK entrypoint.** A program that replaces `ant beta:worker run` inside the sandbox when the sandbox must serve custom tools or use non-default memory sync settings. It constructs `EnvironmentWorker` and calls `handle_item()` (TypeScript: `handleItem()`; Go: `HandleItem()`), which reads the same `ANTHROPIC_*` variables that a spawn script forwards.

**Secret argument.** An alternative to setting `ANTHROPIC_WORK_SECRET` for work claimed with the SDK poller. The name is `work_secret` on Python's `handle_item()`, `workSecret` on TypeScript's `handleItem()`, and `WorkSecret` on Go's `HandleItem()`.